**Q: I do language migrations for a living. Has anyone reported using Opus 4.6 on a big port, and how did it verify its work?**

Ben Lafferty, a Staff Engineer on Shopify's Assistants team, tried one during early access. He had Claude Opus 4.6 port a large library from TypeScript to Ruby for an internal prototype. Anthropic's February 9, 2026 article quotes his account: "It created a shim to run against the existing test cases in the repo, then ported over almost the entire spec in one shot while validating against the original test set." The check on the port, as he described it, was the repository's original tests, which the shim let the model run against.